Two cells in a wine-pairing assistant's eval report both moved up from the starting prompt, but only one is tinted. The developer suspects a rendering bug and wants to see the arithmetic.

This is how the hillclimb eval report is designed. A `Variant` in `state.json` (schema `hillclimb/v2`) can hold `paired`, the per-case delta versus baseline for each criterion, organised by split:

```ts
paired?: { [split]: { [metric_id]: PairedDelta } }
```

A `PairedDelta` records `mean`, `ci_lo`, `ci_hi`, `n` and `significant`, the last being true when the confidence interval excludes zero. The renderer uses `.significant` to gate heat-tinting, so a delta within noise stays neutral. The numbers remain in the object for audit, and the developer can read the untinted metric's interval there.